**Claude Code managed settings and repository credentials**

Claude Code managed settings roll out an organization's plugin by having each developer machine fetch the marketplace itself. The marketplace is the repository that lists the organization's plugins. When that marketplace is a private Git repository, the machine uses the Git credentials already on it. Team and Enterprise organizations choosing this route therefore depend on those local credentials for access to a private repository.